A DevOps contractor has been asked to make a store's merchant-agent summary arrive every morning. She needs to decide where it runs, how it gets its key, what to save, and when to try again.

The scheduled-digest README in Anthropic's commerce-agents repository advises running `run_morning_digest.py` from any job runner on the store's morning schedule, with the credential supplied from the runner's secret store. It also advises keeping the `--out` file as the job's artifact and letting the exit status drive retries.

```bash
python merchant-agent/managed-agents/scheduled-digest/run_morning_digest.py --out digest.json
```

Here `digest.json` holds the whole result as JSON, which is what she archives. The secret she injects is `ANTHROPIC_API_KEY` or `ANTHROPIC_AUTH_TOKEN`. For her retry rule, status 2 means no credential worked and status 1 means any other failure.